Tomás, a freelance translator, keeps hearing clients mention Claude Cowork. He has never opened it, is unsure what it is for, and would not know what to give it first.

His starting point is "Meet Claude Cowork", the opening part of the course "Introduction to Claude Cowork" on Claude Academy (academy.claude.com). Its lessons match his questions one by one. "What is Claude Cowork" explains the product itself. "Setting up Claude Cowork" covers getting it ready to use. "What Claude Cowork can do for you" deals with its uses, and "Hand Claude Cowork your first task" takes up the step of giving it real work. Tomás can take these four lessons in that order, going from a definition to setup, then to possible uses, and finally to a first task of his own.